**Q: My provisioning script may run twice, and some channels were already configured by hand. I believe repeating the Claude Tag channel setup call is fine. True?**

True. The Set Up Slack Channel request in the beta Claude Tag API, `POST /v1/organizations/claude_tag/slack_channels`, can be repeated. If the Slack channel is already set up, the API returns the existing channel.

How the channel came to be set up makes no difference. It may have been set up in claude.ai, by Claude's first use in that channel, or by an earlier request to the API. In all three cases the response is the existing channel, which covers both your second script run and the channels set up in claude.ai.